How a company's revenue has trended and what drove it, how its margins evolved, what its cash flow shows, where its key metrics have been heading, and the historical context behind them are all treated in one part of the report. That part is allotted between 1,200 and 1,800 words. In the initiating-coverage skill, found in the equity-research plugin of anthropics/financial-services, it is titled Historical Financial Analysis.